**Security review flagged a dormant MCP tunnel in our Claude Enterprise setup. What is actually still live, and can I undo a removal if someone complains later?**

Quite a lot is still live. A tunnel that hasn't been removed keeps its tunnel stack (the software you installed on your cluster or host) running, and its tokens and certificate authority (CA) are still stored there.

There is no undo: removal is permanent, so collect any objections beforehand. When you go ahead, take the four steps in this sequence and complete each one before starting the following one:

1. Remove the connectors that point at the tunnel domain.
2. Stop the tunnel stack.
3. Archive the tunnel.
4. Delete the stored credentials.